**`"mobile"` does not equal "all phone use" in Inference hooks**

`"mobile"` is the `source.client` value for an app on a phone or tablet, yet a rule keyed on it covers only part of phone activity. A browser page is reported as `"web"` even on a phone. Any app, a mobile one included, can have a `null` or absent value. A user who controls a computer session from a phone can show the computer's value, such as `"cli"`. Inference hooks are available only to Claude Enterprise organizations.